`federation_issuer_id` (String) is the single required argument of the `anthropic_federation_issuer` data source in the Anthropic Terraform provider. It holds the ID of the federation issuer, a registered external OIDC identity provider, that Terraform should look up. Every other attribute is read-only, including `id`, `name`, `issuer_url`, `jwks` and `poll_status`.

```hcl
data "anthropic_federation_issuer" "example" {
  federation_issuer_id = var.federation_issuer_id
}
```